**Q: I have a wrapper that checks `isinstance(result, Stream)` to decide how to handle Claude responses. Safe to leave alone on `anthropic` 1.x?**

No, that check is on the list of breaking changes. In the `anthropic` Python SDK 1.x, `isinstance` tests against `Stream` have to be retargeted, so find each one and update the class it tests for.

Streaming code has one more break to look for in the same wrapper. Passing `stream=` to `parse()` is gone on 1.x, and `messages.stream()` replaces it. Search for both patterns, `parse(` calls with a `stream=` argument and `isinstance` with `Stream`, then run your test suite if it works without credentials.